Tool calls may still be running when a desktop driver for the Anthropic Python SDK's beta computer toolset shuts down, and the order of the shutdown steps accounts for that. The driver lets those calls finish before it releases its backend, the object that reaches the desktop:

```py
def close(self) -> None:
    super().close()
    self.backend.close()
```

Waiting is what the first line does. At construction time the driver has a matching duty, handing the options it received to its parent with `super().__init__(**options)`. Both `super()` calls go to the base class, `BetaAbstractComputerToolset20260801`.